Network egress controls in Claude Tag determine where data can go when it leaves an Anthropic-hosted sandbox. There are only two exits: hosts covered by an allow layer, and GitHub by way of the GitHub proxy. Requests to any other host are blocked. An admin configures all three allow layers, namely the allowed websites on each credential, the allowed domains, and the network access level of the environment that sessions run on.